Amara built a homemade fallback for her warranty-claims agent: when a result looks shaky, she reruns the entire job on Opus and pays top rates for all the lookup work again. The Claude API's advisor tool splits those roles. A cheaper model acts as the driver and does the legwork, and a more capable model, the advisor, stays on call. The driver consults the advisor when it can't confidently complete a task, so Opus rates apply only to the turns that need high intelligence.

She adds a tool of type `advisor_20260301` to the driver's tools and passes the beta flag `advisor-tool-2026-03-01`. One caution applies: the driver decides when to consult and can settle borderline cases alone. The pattern works best when a cheap signal, such as a payout threshold, gates the consult.